**How Claude gathers details with clickable questions**

Before helping to plan a trip, Claude may want to know the budget, the preferred activities and what matters most. Rather than asking for a typed reply, it can place a set of budget ranges, a list of activities and a way to rank cost, comfort and location at the bottom of the chat. These multiple choice, multi-select and ranking controls in the Claude apps are called interactive inputs. They don't show up every time, because the kind of question and the available information can affect whether Claude offers them.